**Q: Does `inference_geo` in Claude Managed Agents belong to the agent or to the session? I've seen people describe it both ways.**

Both descriptions are partly right. The `inference_geo` setting controls where model inference runs, and Claude Managed Agents gained it on August 7, 2026. Its home is the agent: you set `inference_geo` inside the `model` object when you create the agent, which pins the location for that agent. A single session can then override the agent's value for itself. Think of the agent's setting as the standing choice and the session's override as an exception for one run. The available geos and their pricing are covered under Data residency in the Claude Platform docs.